A 400 error after pointing a Claude API request at a model older than Claude 4.6, for example Claude Opus 4.5, can come from a geography setting left in the request. Those models reject any call that includes `inference_geo`, the parameter for choosing US-only or global inference, so it has to be omitted. Support for it begins with Claude 4.6. Billing for the earlier models is always at standard prices, without the 1.1x US-only multiplier.